**`anthropic-beta: managed-agents-2026-04-01` on Archive Deployment**

`managed-agents-2026-04-01` is the `anthropic-beta` value that Anthropic's example requests send to Archive Deployment (`POST /v1/deployments/{deployment_id}/archive`), an endpoint of the beta Claude API that archives a Claude Managed Agents deployment. The same examples set `anthropic-version` to `2026-10-21`. In curl the two headers look like this:

```bash
-H 'anthropic-version: 2026-10-21' \
-H 'anthropic-beta: managed-agents-2026-04-01' \
```